**`org_data_residency_updated`**

`org_data_residency_updated` is a Compliance API activity (`GET /v1/compliance/activities`) recording that the organization's inference data residency settings were updated. Its optional `updates` array holds objects with these fields:

- `type`: the setting that changed, one of `"allowed_inference_geos"`, `"default_inference_geo"` or `"unspecified"`.
- `previous_value`: optional string or null, the setting's value immediately before the change.
- `current_value`: optional string or null, the setting's value immediately after the change.

```json
{
  "type": "org_data_residency_updated",
  "updates": [
    { "type": "default_inference_geo", "previous_value": "global", "current_value": "us" }
  ]
}
```